To split model costs among its analysts, a sports-statistics company wants its own model gateway to see who started each session. Its self-hosted Claude Managed Agents server offers two `inference.headers` sources for this:

```yaml
inference:
  headers:
    x-creator: { from: creator_subject }
    x-creator-idp: { from: creator_issuer }
```

`creator_subject` is the single sign-on subject of the session's creator, or `server` when the server API key created it. `creator_issuer` is the `issuer_url` of the creator's identity provider, or `cma` for the server API key.

Both are meant for metering at your own gateway, and the gateway should not use them to grant access. The server leaves them off calls to an inference provider's own hostname. Because a subject can be an email address, have the gateway strip both headers before forwarding a call.